**Q: How quickly did Delivery Hero's Herogen ramp up after its first version, and did it hit its targets?**

Herogen, Delivery Hero's autonomous software delivery agent, began with an MVP (minimum viable product) that shipped in Q4 2025 with a single merged pull request, meaning one proposed code change accepted into the codebase. The goal for Q1 2026 was 100 merged pull requests. According to Rodrigue Schäfer, Delivery Hero's Vice President of Platform, the team met that goal before Herogen went GA (general availability) in February. The target was then raised twice. "Then we set 500, met that, doubled to 1,000, met that," Schäfer said. "We ended the quarter at 18 times the original goal."